Whenever a genealogy tool's web research stops partway, its developer's workaround tidies the partial answer, deletes the search call that has no result yet, and appends a user message saying "keep going."

The Claude Messages API expects something different when `stop_reason` is `pause_turn`, the value returned once the loop running server tools such as web search hits its iteration limit. For a request that doesn't enable Resumable Messages (beta), the continuation is built like this:

1. Keep the earlier messages and add the response's `content` as an `assistant` message, with nothing changed. A `server_tool_use` block (Claude's call to a server tool) that has no result block stays in.
2. Send the request with the same `tools` as before, and put no user message after that `assistant` message.

Both the cleanup and the "keep going" message should therefore be removed. If the response includes a `container`, its ID goes back too.